**Picking a hook event by timing in a Claude Code subagent file**

The moment at which a script should run points to the hook event to write in a Claude Code subagent's frontmatter. To act before the subagent uses a tool, choose `PreToolUse`; to act afterward, choose `PostToolUse`. Both match on the tool name, such as `"Bash"`. To act once the subagent finishes, choose `Stop`, which has no matcher input and becomes `SubagentStop` at runtime. These three are the most common events for subagents.